**Q: Claude in Microsoft Foundry went GA. If inference runs on Azure hardware, I assume Microsoft operates it?**

No, Anthropic operates it. New with the general availability (GA) of Claude in Microsoft Foundry, inference, meaning the work of running the model to produce responses, can run on Azure infrastructure in a US data zone, operated by Anthropic. The infrastructure is Azure's, the location is a US data zone, and the operator is Anthropic. Note the wording as well: Anthropic says that inference "can run" this way, and it presents the capability as one that arrived with general availability.